**Changing a Claude Tag network rule without losing its identifier**

When a network rule on a Claude Tag Bundle needs different settings, it can be edited in place and its identifier stays the same. Such a rule is called a Bundle Domain. To edit one, send a `POST` request to `/v1/organizations/claude_tag/bundles/{bundle_id}/domains/{domain_id}`, filling in the Bundle and the rule. The Claude API names this operation Update Bundle Domain, and it is in beta.